# Questions and answers: Code sessions in Claude Desktop on 3P

Code sessions run Claude Code inside Claude Desktop on third-party (3P). Several managed-configuration keys affect them in specific ways.

**Does `disableNonessentialServices` stop GitHub lookups?**
No. With the key set to `true`, the app stops reading the status of GitLab merge requests and Gerrit changes, but GitHub pull requests are untouched. The app finds a session's pull request by looking up the branch name on the repository's GitHub host with the user's own GitHub sign-in, including before the branch is pushed.

**Why did plugins stop updating?**
One cause is `disableAutoUpdates`. At its default of `false`, the app checks Anthropic's update feed and downloads new builds. At `true`, it does neither, IT must redistribute builds, and automatic plugin updates in local Code sessions end unless a user sets Claude Code's `FORCE_AUTOUPDATE_PLUGINS` variable. The key has no effect on `apt` updates on Linux.

**Where does Claude Code's own chart tool work?**
It works in version 19.28495.1 or later, on a macOS or Linux device or over SSH on a macOS or Linux host. Windows and WSL sessions don't have it. Adding `mcp__easel__chart` to `disabledBuiltinTools` turns these charts off.

**Can a drawing reach the network when no `allowedEgressHosts` list exists?**
Drawings are charts, diagrams, and question forms shown in the conversation, and from version 20.3155.0 they can load libraries, map data, and fonts from six public sites, such as `unpkg.com` and `esm.sh`. Without a list, drawings in tasks and chats reach none of them. A drawing in a Code session can reach all six if the device's only configuration is the local configuration file. When `disableNonessentialServices` is `true`, drawings still work but reach no site.